**Q: I teach in England and saw "Oak National Academy" in the Claude marketplace. What does it actually add?**

The Oak National Academy listing in the Claude marketplace is a connector, meaning a link that lets Claude reach an outside service's content. This one brings Oak's teaching resources into your conversations with Claude. The resources are free, fully sequenced and built for England's national curriculum, and the listing sums them up as "Free, national curriculum-aligned Oak teaching resources." Keep in mind two limits that Oak states: Claude can draw on Oak's content but will not always do so, and Claude's outputs are AI-generated and not endorsed by Oak.